**Q: We set `isLocalDevMcpEnabled` to `false`, so no local MCP server can start in Claude Desktop's Code sessions. That still holds, yes?**

Not fully. Claude Desktop v20.24353.0 (2027-01-05) changed this third-party (3P) setting. Even when it is `false`, the local MCP servers of plugins that your organization requires, or installs for all users, start in Code sessions.

To keep those servers off, also set `allowedPluginMcpServers`. Think about its wider reach before you do: `allowedPluginMcpServers` limits remote servers in Code sessions too, not only local ones, so review the remote servers that your developers depend on.